**Splitting up instructions in a larger project**

As a project grows, a team using Claude Code may want its instructions in separate, modular files that are simpler to maintain. It may also want some guidance to enter Claude's context only while Claude is working with certain files, so that unrelated text doesn't add noise or take up context space. Claude Code supports both needs through the `.claude/rules/` directory, which holds multiple instruction files and allows individual rules to be scoped to file paths.